The sensitivity-analysis reference file of the trade-study-report skill, `reference/sensitivity-analysis.md` in the Claude for Manufacturing plugin, opens with the title "The sensitivity analysis — the most valuable part, and the most skipped." The title makes two claims about the step of varying a trade study's criterion weights and rechecking the ranking: no other part of the study is worth more, and no other part is left out as often.